**Q: To trim our Claude app's prompt, we plan to delete a paragraph. The proposal lists four eval cases that should recover once it's gone. Is that enough justification?**

Not yet, because it covers only half of the prediction. Eval transcripts show what a prompt block makes the model do. They don't show what the block prevents, or what it enables without any visible action, so a paragraph can be earning its place while leaving no trace in the transcripts you read.

During eval hill-climbing (rounds of changing the app and rerunning a fixed eval), any proposal to remove something should therefore name the cases expected to regress, not just the ones expected to recover. Send the proposal back and ask for that second list before running the round.